A console error that names `X-Frame-Options` tells the developer of an MCP App in Claude two things about the embedded website, the site that the app's view loads in an `<iframe>`. The site is sending `DENY` or `SAMEORIGIN` in its `X-Frame-Options` header, and it isn't sending a `frame-ancestors` directive. The cause lies in the site's own response headers, so that is where the fix is made.